A grant-writing assistant gives each nonprofit a monthly token allowance and deducts `usage.input_tokens` plus `usage.output_tokens` after every call. Since long drafts began getting summarized automatically, the deductions on some calls look too small.

They are. Threshold compaction (beta header `compact-2026-01-12`, `compact_20260112` edit) on the Claude Messages API writes its summary in an additional sampling step. That step is billed and counts toward rate limits, yet the two top-level fields add up only the non-compaction iterations.

The complete record is `usage.iterations`, an array with one entry per sampling iteration, each carrying its own `input_tokens` and `output_tokens`. A request in which compaction ran has a `compaction` entry as well as the `message` entry. To get the tokens consumed and billed, the allowance code should sum over all entries of that array in place of reading the top-level numbers.